**Q: Got a sample Claude Tag prompt for charting how busy our Slack requests channel is?**

Paste this in the channel you want measured:

```text
@Claude chart the volume of requests in this channel by week, and how long each waited for a first reply.
```

It asks Claude Tag for two things: the weekly volume of requests, and the wait each request had before its first reply. Both come from the Slack channel's history alone, so the channel doesn't need a data warehouse or any other connection. Claude reads the history, posts progress in the thread, and returns a chart with a short answer. Anyone in the thread can then request a different cut of that data.